A Python service relays an agent's activity to the monitoring screen of a data-pipeline product. Its long-running connection occasionally hits a read timeout, and the developer wants one function that produces a complete, duplicate-free sequence after each reconnect.

For a Claude Managed Agents session, the Python SDK's beta methods support this through the consolidation pattern: open the live stream, list the history, and merge the two by event ID.

```python
def connect_with_consolidation(client, session_id):
    stream = client.beta.sessions.events.stream(session_id=session_id)
    history = client.beta.sessions.events.list(session_id=session_id)

    seen = set()
    for ev in history:
        if not ev.processed_at:
            continue
        seen.add(ev.id)
        yield ev
    for ev in stream:
        if ev.id not in seen:
            seen.add(ev.id)
            yield ev
```

History events that have `processed_at` go out first, and their IDs enter `seen`. Stream events follow only when their ID is new. Events without `processed_at` are still queued and arrive later on the stream. The history fetch is required because the stream has no replay.